**`gatewayInternalNetworks` excludes private address space**

`gatewayInternalNetworks`, the Claude Code managed setting (v2.1.268 or later) for a Claude apps gateway on public IPv4 space an organization owns, can't contain a block that overlaps private address space. The excluded ranges are `10.0.0.0/8`, `172.16.0.0/12`, `192.168.0.0/16`, `127.0.0.0/8`, `169.254.0.0/16`, and `100.64.0.0/10`. The key isn't needed for them, because `/login` already accepts a gateway on those addresses without it.